`ImplicitUsings` is a `.csproj` setting that Anthropic C# SDK example code for the Claude API assumes is enabled. Projects created with `dotnet new console` have it turned on through this line:

```xml
<ImplicitUsings>enable</ImplicitUsings>
```

When a project file lacks that line, the `System` namespaces that the code depends on have to be imported by hand. The ones to add, as the code requires them, are `System.Linq`, `System.Collections.Generic`, `System.Threading.Tasks` and `System.IO`.